The skill `google-ads-conversion-qa` is part of Google Ads Optimizer, a Claude marketplace plugin made by Automations.app. Its role is diagnostic and centers on conversion problems in Google Ads. It diagnoses conversions that are inaccurate or missing, duplicate actions, tracking lag, and poor lead quality.